**Q: I'm setting up the Sentry plugin for @claude. What base URL and headers do the API calls use?**

The `sentry` plugin in Anthropic's claude-tag-plugins GitHub repository includes a skill called `sentry-api`, and its endpoint reference lives at `sentry/skills/sentry-api/references/api.md`. That reference says every Sentry REST API request goes to `${SENTRY_URL}/api/0/` and carries a bearer token. A JSON content type is added on any request that has a body:

```
Authorization: Bearer ${SENTRY_TOKEN}
Content-Type: application/json     # on any request with a body
```

A request without a body therefore needs only the `Authorization` header, while a PUT or POST that sends a body needs both. For Sentry's official API documentation, the reference points to `https://docs.sentry.io/api/`.